**Q: Our runbook says to watch for `server returned invalid settings` in Claude Code's remote managed settings warning, but I'm seeing `no setting in the server response could be applied as written`. Is this a new failure? Should I check my network?**

It's the same failure with newer wording. Before Claude Code v2.1.282, this cause in the "Remote managed settings failed to load" warning read `server returned invalid settings`, so your runbook reflects the older text.

Your network isn't what this cause points to. It means the server answered, but none of the server-managed settings it returned passed validation, so Claude Code couldn't apply any of them. The fix is on the server side: ask your administrator to correct the settings there.